**How do I find out which prompts an MCP server has before I ask for one?**

Send `prompts/list`. In Model Context Protocol (MCP) version 2026-07-28, this request goes from the client to the server and asks for a list of the prompts and prompt templates the server has. Its schema name is `ListPromptsRequest`.

It is a paginated request: `jsonrpc`, `id` and `params` are inherited from `PaginatedRequest`, and `params` has the type `PaginatedRequestParams`. The `params` object is required, so include it in every call. Retrieving one specific prompt by name is a separate method, `prompts/get`.

```ts
interface ListPromptsRequest {
  jsonrpc: "2.0";
  id: RequestId;
  params: PaginatedRequestParams;
  method: "prompts/list";
}
```